# Two Zoom Phone Access Errors Compared

The phone reference in the Zoom plugin for Claude, a partner-built plugin in the anthropics/knowledge-work-plugins repository, treats recording auth errors and the "Zoom Phone Has Not Been Enabled" error as separate problems with separate checks.

| | Recording and download errors | Phone not enabled |
|---|---|---|
| Signal | 401/403, or `Invalid access token, does not contain scopes` | Codes `2013`/`2031` |
| Where it appears | `download_url`, recordings, transcripts | Phone endpoints |
| Focus of checks | Token scopes and redirects | Account, entitlement, permission |

**Recording and download errors.** The advice begins with a fresh token generated from the app that owns the needed scopes. After any scope change the app should be re-authorized, and the scope set of the token itself should be verified, not just the app configuration. Redirects should be handled so that auth headers are preserved where needed. A fallback retry path is also recommended for temporary scope or permission regressions.

**Phone not enabled.** This error can occur on Phone endpoints even though the token works for some other APIs or users. The reference says to verify that `account_id` is present in the Server-to-Server OAuth token request and that the token comes from the expected account. Target users must actually hold Zoom Phone entitlement, and the caller or admin context needs permission for account-level Phone resources. The final step is a re-test with two accounts: one known-good licensed admin and one known-good licensed user.